Picking among job offers, deciding which product to buy, weighing investments and choosing a vacation spot share one shape: several options have to be set against each other. Any decision of that kind can be brought to the Claude app, where Claude researches the alternatives and organizes them into a structured comparison. A spreadsheet of travel destinations is one instance of this broader use.